**Glossary: terms for using an LLM as an eval judge**

These terms come up when a language model grades the outputs of a Claude API application in an eval.

**LLM judge.** A model that receives one or more candidate outputs and scores them. It is prone to four biases, each defined below.

**Model under test.** The model whose outputs are being scored.

**Pairwise comparison.** A grading format in which the judge sees two responses, A and B, and compares them.

**Position bias.** An effect of the A/B order on a pairwise verdict. Assign the two slots at random for each case, or grade both orders and average the results.

**Verbosity bias.** A reliable lean towards the longer answer. It persists unless the judge prompt says that length earns nothing for its own sake.

**Self-preference.** The tendency of a judge to favour outputs resembling its own when it comes from the same family as a model under test. Avoid having the exact model under test grade itself.

**Label deference.** The distortion that follows from telling the judge where a response came from. Keep the judge from learning which response is the "reference", the "baseline" or the "human" one.

**Jury.** A small group of judges. For close calls, a jury or a judge from a different model family is worth considering as a counter to self-preference.

**Concrete rubric.** A list of specific properties that the judge can check, used in place of the open question "which is better?". For a product-description eval, "names the material" and "states the dimensions given in the input" are checkable properties.